**Diagnosing a conversation that always fails behind an LLM gateway**

When new conversations work in Claude Desktop on third-party (3P) but one conversation fails on every message, two responses need comparing: the provider's and the LLM gateway's. Pick a failed request carrying earlier thinking blocks and locate the provider's response to it in the gateway's logs. The comparison applies if the provider's message reports an invalid thinking block signature or a thinking block `bound to a different conversation`. Check whether the gateway handed back the same status code and the same error body. If either one differs, consult the gateway requirements for preserved thinking.